Ocean Depths, a maritime theme in the theme-factory skill of Anthropic's anthropics/skills repository, gives two of its four colors background roles. Deep Navy, with the hex code `#1a2332`, is the primary background color. Cream, with the hex code `#f1faee`, has a double job: the theme file assigns it to "Text and light backgrounds." The remaining two colors, Teal and Seafoam, serve as accents.